Failed calls are the ones that the operator of a car-wash membership bot most wants to understand, and they are the ones with the emptiest log entries. On success, the PHP code calls Claude through `$client->messages->raw->create([...])` and records rate-limit headers from the returned `$response`. On failure, an exception is thrown before `$response` is assigned, so only an error string gets logged.

The Claude API PHP SDK puts what's missing on the exception. When a call ends in an error, the headers are read from the exception's `$e->response`, where `$e` is the variable in the `catch` block. The bot therefore has two places to look: the value returned by the `->raw` call when things go well, and `$e->response` when they don't. Its logger can record headers such as `anthropic-ratelimit-requests-remaining` from whichever of the two it has.